**Seeing Claude cost user by user**

When the goal is to learn what each user in an organization cost, in US dollars, over a range of dates, the request goes to the `user_cost_report` path of the Claude platform's beta organization Analytics API.

```
GET /v1/organizations/analytics/user_cost_report
```

This report is per user, is expressed in USD and spans a date range. Anthropic's API reference gives it the [Legacy] tag and the name Get Per-User Cost.